The trade-study-report skill in Anthropic's Claude for Manufacturing plugin explains that a reversed criterion direction leaves no trace in the arithmetic. Its example is a cost criterion scored so that a higher number wins: every cell is populated, every total computes, the ranking is internally consistent, and the table recommends the most expensive option with full confidence. Only checking the stated direction against what was actually computed catches it. The skill locates the failure in a scoring convention entered backward in a spreadsheet cell and never checked again, not in confusion over which direction is correct.